`VideoQuality` is an enum in the Zoom Video SDK for Web, imported from the `@zoom/videosdk` package. The video-sdk/web skill of the Zoom plugin, a partner-built plugin in Anthropic's knowledge-work-plugins repository, lists five members with numeric values from 0 to 4 and marks `Video_360P` as recommended for most cases.

```javascript
import { VideoQuality } from '@zoom/videosdk';

VideoQuality.Video_90P   // 0
VideoQuality.Video_180P  // 1
VideoQuality.Video_360P  // 2 (recommended for most cases)
VideoQuality.Video_720P  // 3
VideoQuality.Video_1080P // 4
```